**Finding one Claude Tag channel from its Slack identifiers**

A caller may know a channel only by the identifiers Slack gives it and need to learn whether it is set up for Claude Tag. The beta Claude Tag API answers through `data`: the channel appears there when it is set up, and an empty `data` means it is not. For this lookup, `limit` and `page` have no effect. The caller makes it by adding `slack_channel_id` to a List Slack Channels request:

```
GET /v1/organizations/claude_tag/slack_channels
```